**Q: I assumed Claude Code's MCP tool timeouts would kill my multi-hour background job in a terminal session. Will they?**

Not by default, if the call became an MCP task, meaning the MCP server answered the tool call with a task and runs the job itself. Outside cloud sessions and claude.ai chats, a task in the background has no Claude Code time limit by default. The tool call time limits, including the wall-clock limit and the idle timeout, apply only until the server answers the call with the task.

That changes if you make Claude wait for the result, using `CLAUDE_CODE_MCP_AUTO_BACKGROUND_MS` set to `0` or `CLAUDE_CODE_DISABLE_MCP_TASK_BACKGROUND` set to `1`. The limits then apply for the whole task, and answered status checks count as activity for the idle timeout.